`StopReason` on a Claude API response can hold the value `"refusal"`. In that case the response also carries `StopDetails`, structured data with two members, `Category` and `Explanation`. The Anthropic C# SDK reads them after checking the stop reason and matching `StopDetails` with the `is { } details` pattern. `Category` is printed through `?.Raw()`, while `Explanation` is printed directly.

```csharp
if (response.StopReason == "refusal" && response.StopDetails is { } details)
{
    Console.WriteLine($"Category: {details.Category?.Raw()}");
    Console.WriteLine($"Explanation: {details.Explanation}");
}
```